Players of a murder-mystery game interrogate suspects whose lines are written by Claude through the Claude API. Occasionally a question about the crime is refused, meaning that the model declines to answer it. The developer's current fix is to show "The suspect stays silent" and hope the player rephrases.

Claude Platform offers a pattern that the developer can run entirely in the game's own code: retrying the refused request on another model. It has three steps. First, the game's code detects the refusal. Second, it sends the request to a second model. Third, it keeps the conversation on that second model.

The third step is easy to miss. After the switch, the player's follow-up questions in that interrogation go to the second model too, so the game has to remember which model each conversation is on.